**Content policy enforcement with Claude**

"Content policy enforcement with Claude" is a Claude Cookbook guide published on August 13, 2026. Its Python notebook builds a content moderation pipeline with three working stages. A written policy is compiled into deterministic JSON rules, typed fields are extracted from text and images, and a rule engine applies the rules to those fields to produce auditable verdicts. Claude handles the compiling and the extraction. The rule engine never calls a model.